**Decision guide: should you take Claude 101?**

Claude 101 on Claude Academy is meant for anyone getting started with Claude at work. The situations below cover the common cases.

*You have never used Claude or any other AI assistant.* The course fits, because it needs no prior experience with Claude or other AI assistants. New users get a guided path from their first message to confident daily use.

*You already use Claude.* Existing users are the second intended audience. For them, Claude 101 is a structured tour of projects, artifacts, skills, Connectors, Enterprise Search, and Research.

*You are on the Free plan.* You can take the course. It requires a Claude account on any plan: Free, Pro, Max, Ultra, Team, or Enterprise. A few of the features it covers cannot be tried hands-on without a paid plan, though. Cowork and Research are available on Pro, Max, Ultra, Team, and Enterprise, and not on Free. Enterprise Search is limited further, to Team and Enterprise. Each lesson notes where such a limit applies.

*You have no Claude account.* Get one first, since an account is a prerequisite. The plan you choose affects which features you can try hands-on, not whether you meet the requirement.

*You need to know the time commitment.* Plan for 2.5 hours across 13 lessons, with 1 quiz. The course offers a completion badge.